**I've always written my own while-loop: call the model, check for a tool request, run it, call again. Where does that loop go with Claude Managed Agents?**

You don't write it. Claude Managed Agents (beta) runs the agent loop on your behalf, and Claude works out which tools to use from the user's message. Your part is to define the agent (model, system prompt and available tools), start a session, send a user event and read the events that come back.

Take a `claude-opus-5-6` agent with the prebuilt `agent_toolset_20260401` tools, asked to write a Python script that saves the first 20 Fibonacci numbers to `fibonacci.txt`. The message names no tools, yet a typical run shows `write` followed by `bash` twice. Give an agent only the tools it needs.